Wrapping an MCP server as custom tools lets an agent in Claude Managed Agents (beta) use a server that lives inside your network, with no tunnel to run. Custom tools are tools your own code executes. In this setup the self-hosted sandbox worker becomes the MCP client, and you declare the server's tools on the agent as custom tools. The server needs no inbound connectivity from outside your network. Anthropic receives the declared tool definitions, each call's input and the result that the worker posts back.